Temper, Datadog's kernel for agent-written specifications, was reached by way of three earlier projects: Courier, BitsEvolve and Helix. Each of them exposed the bottleneck for the next. The July 21, 2026 claude.com article on Temper frames this path with two terms. Mechanization means that agents do more of the work, while industrialization means that work becomes repeatable, verifiable, controllable and scalable.